**I'm adapting a GitLab job for Claude Code to use Amazon Bedrock. Which variables, image and trigger does the Bedrock example use?**

The Amazon Bedrock example job for Claude Code GitLab CI/CD (beta) sets two job variables, `CLAUDE_CODE_USE_BEDROCK: "1"` and `AWS_REGION: "us-west-2"`. It runs on the `node:24-alpine3.21` image, and its single rule matches pipelines whose source is `web`. These parts of the job look like this:

```yaml
claude-bedrock:
  stage: ai
  image: node:24-alpine3.21
  rules:
    - if: '$CI_PIPELINE_SOURCE == "web"'
  variables:
    AWS_REGION: "us-west-2"
    CLAUDE_CODE_USE_BEDROCK: "1"
```

The complete job also includes an `id_tokens:` block, a `before_script` that installs tools and obtains temporary AWS credentials, and a `script` that runs `claude`.